`anthropic.NewClient` creates the client that a Go program uses to call the Claude API through the Anthropic Go SDK. It accepts functional options, and `option.WithAPIKey` is the one that supplies the API key directly:

```go
client := anthropic.NewClient(
	option.WithAPIKey("my-anthropic-api-key"),
)
```

The option can be left out. Called as `anthropic.NewClient()`, the constructor falls back to the `ANTHROPIC_API_KEY` environment variable, which it looks up with `os.LookupEnv`.